Twelve hours before a meeting takes place, a brief should already be sitting in it: that is the behavior OpusClip planned for one of its proactive agents. To do this, the agent listens for new calendar events. OpusClip's B2B revenue team, which builds its go-to-market workflows with Claude Code, described it as a pre-call research agent and was building toward it alongside a campaign reply triage agent and an account-health watcher.